A DevOps contractor named Ibrahim is writing the startup script for a containerized Zoom recording bot. The cloud machine has no physical microphone or speaker, so he needs software stand-ins for them.

For headless bots built on the Zoom Meeting SDK for Linux, raw audio requires PulseAudio, which supplies virtual audio devices. The meeting-sdk/linux skill in the partner-built Zoom plugin (GitHub repository anthropics/knowledge-work-plugins) gives three commands:

```bash
pulseaudio --start --exit-idle-time=-1
pactl load-module module-null-sink sink_name=virtual_speaker
pactl load-module module-null-sink sink_name=virtual_mic
```

The first line starts PulseAudio with `--exit-idle-time=-1`. The two `pactl` lines each load `module-null-sink`, creating one virtual device named `virtual_speaker` and another named `virtual_mic`. In the skill's sequence these commands come after installing `pulseaudio` and `pulseaudio-utils` and after creating `~/.config/zoomus.conf`, a file with a `[General]` section containing `system.audio.type=default`. Ibrahim keeps that order in his script.